**`tool_use` on the last response of a Resumable Messages turn**

`tool_use` as the `stop_reason` calls for two steps when a Claude API response under the Resumable Messages beta has no `available` resumption token. First, add that response's `content` to the turn's `assistant` message. Then handle client tools across the whole turn, because earlier responses of the same turn can have tool calls too.